Message threads, the public beta feature that sends only new messages on each turn, came with one measured result in Anthropic's changelog entry of November 2, 2026. Anthropic reported that in Claude Code, requests with 500K to 1M tokens saw median time to first token drop by about 35%. Time to first token is the delay before a response starts to arrive. The figure is a median, and it was given for Claude Code requests in that size range.